**Q: When auto mode can't check an action, my terminal asks for approval, but our background jobs just get denied. When does Claude Code deny rather than ask?**

Auto mode can't check actions when the server-side checks aren't reaching the session and the API has stopped accepting Claude Code's fallback classifier requests. On v2.1.337 or later, Claude Code then denies an action instead of asking in these places:

* `-p` runs
* background sessions
* agent teammates' split panes
* Desktop routines
* the Agent SDK, by default

Your configuration can cause the same result. Claude Code also denies instead of asking if `autoMode.soft_deny` or `autoMode.hard_deny` rules come from managed settings or from the `--settings` flag.